**Is every `output_format` argument affected by `anthropic` 1.x?**

*Someone flagged `output_format` as a thing to check for the `anthropic` Python SDK 0.x to 1.x upgrade. We pass it all over the place. Do I have to rewrite all of it?*

That depends on what value you pass. The helper argument written as `output_format=Model` is unchanged in 1.x, so those calls can stay as they are. The affected form is a raw dictionary, written as `output_format={...}`.

List the occurrences and sort them by the kind of value:

```bash
rg -n -F "output_format"
```

Where the argument is a variable, trace it back to see whether it holds a raw dict. Only the dict cases go on your edit checklist.